# Worked example: one bug, three patches

This illustration applies the rules of "Unblocking code review with the Claude Agent SDK", the `pr_review_crew` recipe in anthropics/claude-cookbooks, to an imagined pull request.

**Finding.** The bug hunting agent holds two copies of the code: the pull request's version and the version that preceded it. It feeds one input to both and reports a suspected bug.

**Proving.** A fresh session writes a failing test for the suspected bug. The recipe's code runs that test twice on both versions, and a rule in code makes the call. Suppose the rule counts the bug as proven. The test is now the bug's proving test.

**Fixing.** Code accepts a fix only when the proving test passes, no other test breaks, no protected file changed and the patch changes something. Consider three patches that the patcher agent might produce:

- *Patch A* makes the proving test pass but breaks a different test. It does not stand.
- *Patch B* makes the proving test pass and breaks nothing, but it altered a protected file. It does not stand either.
- *Patch C* makes a real change, leaves protected files alone, passes the proving test and breaks no other test. It stands.

An empty patch would fail as well, since the patch must change something.

**Other versions.** "Unblocking Code Review with Claude Managed Agents" builds these find, prove and patch steps on Managed Agents. The full app is `pr-review-crew` in anthropics/claude-quickstarts, which comes with triage, a skeptic, review, repair and a GitHub Actions workflow.